An internal wiki tool drafts articles with Claude and saves whatever text comes back. An editor finds a page holding two paragraphs and half a sentence, stored as though it were finished.

The tool read the content without asking how the response ended. On the Claude API, a safety classifier (a check on requests and responses) can decline a request partway through the output. The result is a refusal, which still arrives as a normal response and may contain part of an answer.

The fix is a matter of order. The tool checks `stop_reason` first and reads `content` only afterward. When `stop_reason` is `refusal`, it discards any partial output, so the fragment never reaches the wiki. In its place, the editor sees the `explanation` from `stop_details`, or a message that the tool's developer wrote. A custom message is needed because `explanation` can be `null`.